**All I want is a read-only dashboard of Claude Tag Bundles. Do the organization restrictions get in the way?**

Mostly they don't. Some Claude organizations have restricted changes, meaning they can't add repositories, plugins, credentials, or domain entries to a Bundle, but the Claude Tag API doesn't apply those checks to reads. A dashboard that only reads Bundles is exempt from them.

Plan for one exception. An organization that uses a customer-managed encryption key (CMEK) can get a `403` with no `error_code` on any request, and reads are included. Your error handler should therefore cope with a `403` in which that field is missing. The API is in beta and available to Claude Enterprise organizations only.